**Code patterns for V1 `query()` and V2 sessions in the Claude Agent SDK**

`query()`, the V1 function of the Claude Agent SDK, is used in TypeScript as the direct target of a `for await` loop, with the prompt passed inside an object:

```typescript
for await (msg of query({prompt}))
```

`session.send()` and `session.stream()` belong to the V2 Session API (`unstable_v2_*`). The send is awaited first, and the loop over the stream comes after it:

```typescript
await session.send('Hello!');
for await (const msg of session.stream()) { /* ... */ }
```